To get HL7 FHIR R4 healthcare data exchange knowledge into Claude Code, a developer begins by adding a plugin marketplace:

```
/plugin marketplace add anthropics/healthcare
```

With the marketplace added, the next step is to install the plugin:

```
/plugin install fhir-developer@healthcare
```

These two steps together install the FHIR Developer agent skill, which helps Claude Code connect healthcare systems faster and with fewer errors.